A canonical answer in an eval can go stale, and a rubric can be slightly mistaken about a single feature of a Claude-powered app. Neither possibility is excluded by having shown the eval to be trustworthy at the outset of `/claude-api hillclimb`, the loop that tunes the app against that eval round after round. When one of these faults surfaces during the rounds, as a feature that will not improve despite added content, it is called mid-run grader drift.